Cluster admin rights are all that a DevOps engineer at an event-catering company has, and she wonders whether she can finish the job alone. The job is letting staff ask Claude in claude.ai about menus held by an internal MCP server.

An MCP tunnel in Claude Enterprise does this, and its setup is divided between two people. Everything in claude.ai belongs to an Owner, meaning someone with the Owner or Primary Owner role, who creates the tunnel and its tokens. The engineer's part is deploying the tunnel stack. On Kubernetes she can pick Helm, Argo CD, `kubectl apply`, or Kustomize. On a Linux host she would use Docker Compose instead.

The MCP servers are then added as connectors. Since the deployment depends on the tunnel ID, the domain, and the tokens, she books time with an Owner first.